**Q: How do I give Claude Cowork my webinar files, and where do the finished drafts end up?**

Set a working folder. Drag the files you'll use into one folder on your machine: the transcript and slides, plus attendee questions and a brand-voice guide if you have them, since those two are optional. Then give Claude access to that folder in the Claude desktop app.

Claude reads the files where they sit. It writes each draft back into the same folder as its own file, next to the transcript and slides. A folder such as `Webinars / apr-platform-overview` therefore holds both the source material and the drafts. Review them locally, then publish from wherever you normally do.